**Q: What was the Claude in Chrome pilot, and could anyone sign up at launch?**

A: Access was limited. On August 25, 2025, Anthropic announced a pilot of Claude in Chrome, a Claude extension for the Chrome browser through which trusted users could instruct Claude to take actions on their behalf inside the browser. The pilot started as controlled testing with 1,000 Max plan users, and people who wanted to take part joined a waitlist. Anthropic said it would expand access gradually as it developed stronger safety measures and built confidence through this limited preview.